**Letter case when naming a Claude Code output style**

Capitalization matters in one place and not in another when you select a style in Claude Code. At the prompt, `/output-style concise` works in lowercase, since that command disregards case. In a settings file, the name must be written with the same letter case as the style itself: `Proactive`, `Concise`, `Explanatory`, or `Learning` for those built-in styles. The field where the case must match is `outputStyle`:

```json
{
  "outputStyle": "Learning"
}
```